**`organization_data_location_unknown` on a Compliance API delete: will backoff get me past it?**

No. This error always carries `x-should-retry: false`, and a retry returns the same response. It is a 503 with this message:

```text
Anthropic cannot establish where an organization's data is stored, so nothing was deleted.
```

Two calls can return it: `DELETE /v1/compliance/apps/projects/{project_id}` on a project in the new projects experience, and `DELETE /v1/compliance/apps/chats/files/{claude_file_id}` on one of its files. Detect it through `error.details.error_code` and exclude it from generic 503 retry logic. Should you still need the content removed, ask your Anthropic representative and supply the `request-id` response header.